A shared link can make one Claude Code session run on `claude-sonnet-5-5` without altering the recipient's default model. The recipient needs a recent Claude app: 1.261118 or later on Android, or 1.261109 or later on iOS. The setting is the `model` parameter on `https://claude.ai/code/new`, which accepts a model ID. Browsers disregard it, and the app falls back to the person's default in certain cases, including when the linked model supports Auto mode (a permission mode) and their default doesn't.

```text
https://claude.ai/code/new?repo=acme/web-gateway&model=claude-sonnet-5-5
```